**Worked example: a doctor's appointment in 100 days**

The Claude Academy course "Claude with Amazon Bedrock" tests its Python reminder project with one message: "Set a reminder to go to the doctor. The appointment is in 100 days". Claude has three tools available, meaning functions that it can ask the notebook to run: `get_current_datetime`, `add_duration_to_datetime` and `set_reminder`.

The message gives a distance in days and no calendar date, so the reminder can't be created right away. The Claude model used in the course's notebook breaks the request into logical steps automatically and explains its plan before it executes each tool call. The calls come in this order:

1. `get_current_datetime` supplies today's date.
2. `add_duration_to_datetime` adds 100 days to that date.
3. `set_reminder` creates the reminder.

A single request can carry all three calls because of how the notebook's `run_conversation` function is written. It passes the tool schemas to its `chat` function and keeps looping until the stop reason is something other than "tool_use".

In the course's run, the output showed Claude's plan, the calculated future date and a confirmation, with the reminder "Go to the doctor appointment" printed for 2025-07-12T00:00:00. The word "printed" matters here. The `set_reminder` function provided in the course does nothing beyond printing output. It could be extended to integrate with a real reminder system, but the version used in this example isn't connected to one.